`secondaryAudio` is an option of `startShareScreen` in the Zoom Video SDK for Web. Setting it to `true` shares system audio together with the screen. In the Zoom plugin's reference, the option goes in an object passed as the second argument, after the DOM element used for the share, and the call is made on the stream from `client.getMediaStream()`.

```javascript
const stream = client.getMediaStream();
const shareElement = document.getElementById('share-element');

await stream.startShareScreen(shareElement, {
  secondaryAudio: true
});
```